`"refusal"` and `"end_turn"` are the two `stop_reason` values on a Claude API on-demand compaction request (beta `compact-2026-09-04`) for which the recommended action is to continue without a summary. `"refusal"` means the request was declined, and the response's `stop_details` identifies the policy category behind it. `"end_turn"` means the summarization call returned no text. In both cases the response is a 200 with empty `content`, and you can compact later.